**One repository, several ways of adding it**

Developers may reach one Claude Code plugin marketplace in several ways: as the GitHub repository `your-org/your-marketplace`, as a `git` URL cloning it, over `ssh://` or `https://`, with or without `.git` or a final slash. The allowlist regards each variation as a separate value, so approving one form leaves the others uncovered. An administrator therefore lists each form in use as its own entry in the managed setting `strictKnownMarketplaces`:

```json
{
  "strictKnownMarketplaces": [
    { "source": "github", "repo": "your-org/your-marketplace" },
    { "source": "git", "url": "https://github.com/your-org/your-marketplace.git" }
  ]
}
```